**Digits in the Claude plugin marketplace**

Digits is one of the plugins listed in the Claude marketplace, at claude.com/marketplace/plugins/digits. Its tagline is "Track and analyze your finances with Digits," and the listing says that the plugin turns a user's Digits financials into a live data feed for Claude. The listing then describes two ways of putting that feed to work.

The first is asking questions. According to the listing, a user can get instant answers from Claude on three subjects: transactions, balances and financial statements. In this mode the user raises a question when it comes up, and Claude answers it.

The second is automation. The listing says that a user can configure Claude to automate recurring tasks, and it gives three examples: weekly cash summaries, burn rate alerts and board-ready reports. Burn rate is the pace at which a company spends its cash, and a board-ready report is one fit to be shown to a company's board of directors. Here the user does the configuring, and the task is one that repeats.

Both uses appear in a single sentence of the Digits listing, which reads: "Get instant answers about transactions, balances, and financial statements, or configure Claude to automate recurring tasks — weekly cash summaries, burn rate alerts, board-ready reports."